TestChimp MCP, according to its Claude marketplace listing, gives Claude a full QA (quality assurance) workflow for a repository. It does this by connecting to the user's TestChimp project and reading coverage signals from it. The listing names three of those signals: scenario coverage, API contract coverage and TrueCoverage. TrueCoverage is the signal that comes from real user behaviour.